**Q: I'm a financial advisor and fairly new to Claude. A colleague told me that Zocks just hands Claude an address book of my clients. Is that all it connects?**

No, it covers more than contact records. The Claude marketplace listing for Zocks says that it connects Claude to the client data financial advisors rely on. The listing names conversation intelligence and meeting insights as part of that data, along with the goals, concerns and planning opportunities captured across every interaction with a client. Contacts are one piece of it, since the listed tools include `contacts_search_contacts` and `contacts_get_contact_details`, but other tools cover meetings and AI results.